Appliance manuals arrive at a repair-shop directory as PDFs hundreds of pages long. The developer wants the text extracted, the wiring diagrams saved as images, and a neatly typeset one-page summary produced for technicians. So far she pays a separate conversion service for part of this.

In a `cloud` environment of Claude Managed Agents (beta), the agent's sandbox already has the tools. The Poppler utilities `pdftotext` and `pdftoppm` and the `qpdf` program are installed for PDF processing. For work inside a script, the pypdf library is present, though only for the default `python3` interpreter (Python 3.11). TeX Live handles typesetting through `pdflatex`, `xelatex` and `latexmk`, so the summary can be written in LaTeX and built in place.

A self-hosted sandbox is different: it runs on your infrastructure with whatever your worker provides.